The chief of staff at a mid-sized logistics company has to plan an AI rollout for departments whose work looks nothing alike. Accountants live in data, lawyers in documents, sellers in relationships, and she wonders whether each group needs its own method.

Anthropic's guide "How teams at Anthropic use Claude Cowork" describes four of its internal teams as four archetypes of knowledge work: data-heavy (finance), document-heavy (legal), relationship-heavy (sales) and cross-functional (product). According to the guide, all four followed the same pattern: start with a specific pain point, build a plugin, iterate. The guide also reads the four stories another way, saying that each team climbed the same five levels of Claude Cowork adoption, just against different work. She can match each department to the nearest archetype and begin by asking what specific pain point it has.